Olivia is a product engineer who needs last week's signup numbers before a planning meeting. The data sits in BigQuery, and her habit is to dig out an old query, adjust it by trial and error, and paste the results into a spreadsheet.

Claude Code can do that work. She asks Claude to use the `bq` CLI, the command-line tool for BigQuery, to pull and analyze the metrics on the fly. She also keeps a BigQuery skill checked into the codebase. Skills live at `.claude/skills/<name>/SKILL.md` and are shared with the team. The Claude Code team's take on this habit: "Personally, I haven't written a line of SQL in 6+ months."

A teammate whose data is stored elsewhere can do the same thing, because the approach works for any database that has a CLI, MCP, or API.